The SignWell plugin in the Claude marketplace, a Model Context Protocol (MCP) server for SignWell's e-signature workflows, lists 14 tools. Grouped by the prefix of their names, they fall into three sets. Six begin with `document_`, such as `document_create`. Another six begin with `template_`, such as `template_list`. The remaining two begin with `file_`, and those are `file_store` and `file_validate_text_tags`.